**The `relay` block: `tunnel_id` and `token_file`**

`relay` is a block of two keys in `config/tunnel-client.yaml`, used by the tunnel client of a Claude Enterprise MCP tunnel on Docker Compose. `tunnel_id` takes the literal text `${TUNNEL_ID}`, which you leave as written and don't replace with your tunnel's ID. `token_file` is the path of the connect token inside the container.

```yaml
relay:
  tunnel_id: ${TUNNEL_ID}
  token_file: /etc/tunnel-client/connect-token
```